Eight read tools, one search tool and six write tools add up to the 15 tools that Claude gets for working with Trello. The single search tool is `trelloSearch`, while the others carry either a `trelloRead` or a `trelloWrite` prefix followed by the kind of object, as in `trelloReadList` and `trelloWriteList`. This set is the tool list of the Trello connector for Claude, as shown in the Claude marketplace.